**My Managed Agents worker sits inside our network, so it'll connect to the private MCP server in front of our wiki, right?**

No. In a Claude Managed Agents (beta) self-hosted sandbox, the worker is the program you run to execute tool calls, and what runs inside your network is the bash tools, the file tools, and any custom tools that worker serves. Connections to the agent's MCP servers are made by Anthropic, not by the worker.

For a private MCP server such as the one fronting your wiki, you can use an MCP tunnel. Tunnels work with a cloud environment and with a self-hosted sandbox alike. They are in research preview, require an access request, and are available only on the Claude API.